The operations chief at a logistics company notices that only the sales team has a meeting tool, because it costs too much to give to everyone. When an account passes to the support team, what was said on earlier calls does not travel with it.

Anthropic's case study on Otter, the AI Meeting Assistant that uses Claude, says Otter breaks down such information silos by being accessible across departments. Specialized tools are limited to specific teams by cost, while Otter's competitive pricing enables company-wide deployment.

Richard Tasker, Otter's Director of Product Management, said: "The value is in having everybody using the same AI meeting note taker regardless of which virtual meeting platform is used." He explained that this is crucial to smooth information exchange and handoffs between teams.